Priya builds an internal assistant with the Claude Agent SDK and connects three MCP (Model Context Protocol) servers to it. One of them never seems to contribute anything, and she has been guessing which one by commenting servers out one at a time. The Agent SDK reports connection results directly: at the start of each query it emits a `system` message with subtype `init` that lists every MCP server and its status.

In TypeScript, she loops over `message.mcp_servers`:

```typescript
if (message.type === "system" && message.subtype === "init") {
  for (const server of message.mcp_servers) {
    if (server.status === "failed") {
      console.error(`Server ${server.name} failed to connect`);
    }
  }
}
```

In Python, the list lives under `message.data`:

```python
if isinstance(message, SystemMessage) and message.subtype == "init":
    for server in message.data.get("mcp_servers", []):
        if server.get("status") == "failed":
            print(f"Server {server['name']} failed to connect")
```

Either loop prints the names of the servers that failed.